**Q: I just hooked Fingerprint up to Claude and I'm staring at an empty chat box. What kinds of things am I supposed to ask it?**

The Claude marketplace listing for the Fingerprint connector, which links Claude to Fingerprint's device intelligence platform for fraud prevention, suggests four starter prompts:

- "Show me bot traffic from the last hour."
- "Is this signup spike part of a coordinated operation?"
- "Who are my most suspicious visitors and why?"
- "Help me implement Fingerprint to protect my site."

The first three are investigation questions about traffic and visitors recorded in your Fingerprint workspace. The fourth is a request for development help, since the connector also supports developers who are adding Fingerprint to their own applications.